Drawing a Chart.js chart in a dashboard from Anthropic's `/build-dashboard` skill starts with a `<canvas>` that has an id, such as `revenue-chart`. Each chart function looks the canvas up by that id, requests its `'2d'` context, and returns the `new Chart` instance it creates. The canvas sits beside an `h3` with class `chart-title` inside a `div` with class `chart-container`, markup that the data plugin (knowledge-work-plugins repository) calls the Chart Container Pattern.

```javascript
const ctx = document.getElementById(canvasId).getContext('2d');
return new Chart(ctx, {
```